# Exercises: Does the Request Match the Claude Tag Domain Entry?

In the Claude Tag API, a beta available to Claude Enterprise organizations, a Bundle's domain entries allow or block requests. The fields sent in `match` are lists, and an entry matches only a request that fits at least one item in each of them. Fields omitted when the entry is added take defaults that depend on the action. Consider two newly added entries:

```json
{"match": {"hosts": ["wiki.example.com"]}, "action": {"type": "allow"}}
```

```json
{"match": {"hosts": ["files.example.com"], "ports": [8080]}, "action": {"type": "block"}}
```

**1. `HEAD` to `wiki.example.com` on port 443, path `/team/notes`.**
The allow entry matches. Its defaults are port `443`, the methods `GET`, `HEAD` and `OPTIONS`, and every path.

**2. `PATCH` to the same host, port and path.**
The allow entry doesn't match, because the method fits nothing in the default list. Listing `PATCH` in `methods`, or sending `methods` as `null`, would change that.

**3. `PUT` to `files.example.com` on port 8080.**
The block entry matches. With `methods` and `path_patterns` omitted, a block entry covers every method and path.

**4. `GET` to `files.example.com` on port 443.**
The block entry doesn't match, since 443 isn't in its `ports` list. Had the entry been added with only `hosts`, it would cover every port too. Setting `ports` to `null` has that same effect on a block entry.

**5. Can the allow entry use `"ports": null`?**
No. An allow entry's `ports` has to be a list of numbers from 1 to 65,535.

**6. Which field can't be omitted?**
`hosts` has no default for either action.